# Name collisions and untrusted projects in Agent Skills discovery

Agent Skills is an open standard in which a skill is a directory containing a `SKILL.md` file. A client (the agent or development tool that supports the standard) needs at least three fields for every skill it finds: `name` and `description` from the file's frontmatter, and `location`, the absolute path to the `SKILL.md` file. These records live in an in-memory map keyed by `name`, so lookup is fast when a skill is activated.

Two skills can claim the same `name`, and the client needs a deterministic rule to settle which one is used.

**Across scopes.** Project-level skills are found relative to the working directory, and user-level skills relative to the home directory. The universal convention among existing implementations is that the project-level skill overrides the user-level one.

**Within one scope.** A skill named `code-review` might exist under both `<project>/.agents/skills/` and `<project>/.<your-client>/skills/`. Keeping the first one found is acceptable, and so is keeping the last one found, provided the client chooses one rule and applies it consistently.

Whenever names collide, the client logs a warning so the user learns that a skill was shadowed.

Project-level skills raise a separate question of trust. They arrive with the repository being worked on, and that repository may be untrusted, as with an open-source project that was just cloned. Implementers should consider a trust check that loads project-level skills only when the user has marked the project folder as trusted. The check stops an untrusted repository from silently injecting instructions into the agent's context.